**Will tagging every chat and session empty the no-project rows?**

*My plan is to have everyone tag their chats and keep sessions in projects, so that nothing is left unattributed.*

That plan won't guarantee it. In a Usage and Cost Analytics API report grouped by project and project tag (a beta feature, header `analytics-usage-cost-2026-08-24`), what the session carries doesn't always give the row a project ID.

Usage outside a project lands in the rows with no project ID even if its chat or session has a tag. Separately, some usage that had no project assigned when it occurred lands there too, although its session has a project. Both cases are expected, and in that report those rows have no tag value either.